**Q: What should `max_tokens` be for an agentic coding setup on Claude Opus 5.6? I'm in Go, if that matters.**

Use 128,000 tokens, the model's maximum. In Go and C# the field is `MaxTokens`; in Java and PHP it's `maxTokens`. Claude Opus 5.6's thinking counts toward this output limit even when the thinking content isn't returned to you, so the limit has to leave room for it on top of the visible reply. For work other than agentic coding at `xhigh` or `max` effort, the two highest levels of the setting that controls token spending, start at 64,000. With limits this large, stream the response.